# Review Notes: A Savings Estimate for a Claude API Agent

A teammate submitted a plan to cut the spend of a 40-turn agent built on the Claude API. The plan included a savings ceiling, meaning the most that each change could save. These are the review comments.

**Comment 1: the input volume is undercounted.** The estimate counts each message once. An agent loop does not work that way: each request repeats the system prompt, the tool definitions and all prior turns. In this agent's 40 turns, the opening turn is sent 40 times. Please recount input on that basis.

**Comment 2: caching is modeled as removing tokens.** The spreadsheet deletes cached content from later requests. Prompt caching leaves the resending in place. The cached portion still travels with each turn and is charged at the model's cache-read rate in place of the base input rate. Keep those tokens in the sheet and change their price.

**Comment 3: one cache-read figure is used for every model.** Cache reads cost a small fraction of base input, but that fraction is set per model. The sheet needs the rate of the specific model that each workload calls.

**Comment 4: the multipliers were copied from an old note.** The cache write rates and the batch discount in the sheet may no longer be current, because such multipliers can change. Check them against Anthropic's Pricing page as it stands today, and do so before calculating any ceiling.

The estimate can be resubmitted once these four cells are corrected.